**Sandbox file limits reaching `excludedCommands` on Linux**

A command in `excludedCommands` can still be held to the `sandbox.enabled` file limits in Claude Code on Linux. Paths it needs are opened up through `sandbox.filesystem.allowWrite` or `sandbox.filesystem.allowRead` in user settings. This began with version 2.1.359 on January 5, 2027, and it happens when Claude Code runs with `CLAUDE_CODE_SUBPROCESS_ENV_SCRUB`.